**Q: We haven't hooked our ERP up to Claude for Manufacturing, so I assume the supplier escape chain is off limits until IT does that?**

No, you can run it now. The supplier-escape-to-alternate-source skill in Anthropic's Claude for Manufacturing plugin requires no connector. Where connections exist, it reads Microsoft 365 and the ERP, which can be Oracle NetSuite or Infor M3. Without them, it works from pasted findings, uploaded drawings and file exports. Two inputs are named for the chain itself. One is the nonconformance, which can come from inspector notes, an inspection export or a customer complaint. The other is the drawing and specification, as PDF. Everything else is whatever its three member skills (`ncr-writeup`, `root-cause-capa` and `supplier-quote-request`) read.